**My request for the Claude model list came back as a 400. Where in the response does it say which specific error it was?**

Look in the response body at the path `error.details.error_code`. For the Claude API List Models endpoint (`GET /v1/models`), an endpoint-specific code appears as the value of that nested field: inside `error`, then `details`, then `error_code`.

The two codes specific to this endpoint are `organization_on_hold` and `claude_code_key_creator_not_member`, and each is returned with HTTP status 400. If your organization hits the first one, for example, `error.details.error_code` has the value `organization_on_hold`. The endpoint can also return the general HTTP errors that apply to any method.